An IT administrator at a logistics firm has several Slack workspaces connected to Claude Tag. A manager from the warehouse division asks how Claude is configured in their workspace specifically, and the administrator wants one record for that workspace rather than a guess.

The Claude API has a beta endpoint for this lookup, called Get Slack Workspace. It is a GET request to `/v1/organizations/claude_tag/slack_workspaces/{id}`, where `{id}` is replaced by the workspace's identifier. The response covers exactly one Slack workspace and includes that workspace's settings, so the administrator can read values such as the model and reply mode directly.

```bash
curl https://api.anthropic.com/v1/organizations/claude_tag/slack_workspaces/$ID \
    -H 'anthropic-version: 2026-10-21' \
    -H 'anthropic-beta: experimental-claude-tag-2026-10-21' \
    -H "Authorization: Bearer $ANTHROPIC_API_KEY"
```